**Q: I remember that developers could add models to our managed `availableModels` list in Claude Code just by listing them in their own settings. Is that still how it works?**

No, that was the behavior before Claude Code v2.1.175, when entries from lower-precedence scopes merged into the managed list. From v2.1.175 on, if the managed settings that Claude Code applies define `availableModels`, that list alone applies, and entries in a developer's own settings don't extend it. The one exception is a host platform that replaces the list.

Merging still happens when those managed settings don't define the allowlist. In that case Claude Code concatenates the `availableModels` lists from user, project and local settings and removes duplicates.